**`registerAppResource`**

`registerAppResource` from `@modelcontextprotocol/ext-apps/server` serves an MCP App's bundled HTML when the host requests the UI resource. The TypeScript call below passes the `McpServer`, the `ui://` resource URI twice, an object with `mimeType: RESOURCE_MIME_TYPE`, and an async handler. The handler reads `dist/mcp-app.html` as utf-8 and returns it in a `contents` array.

```typescript
registerAppResource(
  server,
  resourceUri,
  resourceUri,
  { mimeType: RESOURCE_MIME_TYPE },
  async () => {
    const html = await fs.readFile(
      path.join(import.meta.dirname, "dist", "mcp-app.html"),
      "utf-8",
    );
    return {
      contents: [
        { uri: resourceUri, mimeType: RESOURCE_MIME_TYPE, text: html },
      ],
    };
  },
);
```